**Getting a style across when words fail**

Some writing styles resist description. Imagine briefing a coworker who will reply to your email during your vacation. You could try to explain your voice, but handing over several messages you've already sent is easier, and the coworker can read them and match you. When an app on Claude Platform needs Claude's replies to follow a particular format and tone, the equivalent technique is to add a few examples of good replies to the prompt.